**Shortlist for our Claude API bill: model swap, prompt caching, lower effort. How should I sequence the commits?**

Make three separate diffs: prompt caching first, lower effort second, the model swap last. The order of application is fixed as free wins (changes that cut cost without lowering output quality), then effort and budgets, then model. It holds even when the model swap has the largest expected saving.

One lever per diff gives you a clean revert and lets you attribute each measured effect to the change that caused it. Measure each diff before applying the next. Your ranking by expected savings still has two jobs: it decides which levers make the list, and where the eval budget is spent.